**Q: We want Cowork for Marketing only on our Claude Enterprise plan. Should I switch it on for the org first and then sort out the roles?**

Enable it last. When setting up role-based permissions in Claude Enterprise, turn on a feature at the organization level only after roles, groups, and member migration to the "Custom" role are complete. That order puts custom role capabilities in place first, so there is no window in which unauthorized members could access the feature.

Once migration is finished, open the feature's settings page in Organization settings, here Organization settings > Cowork, and enable it for the organization. Repeat this for any other feature you want to control per group. Enabling features at the organization level requires the Owner role.